**I'm setting up Claude Tag with Confluence, Google Drive and our ticket tracker. How do I keep it to just our team's material in each one?**

Scope the account you connect in each tool, since a Claude Tag connector reaches exactly what that account reaches. For Confluence or any other wiki, grant the service account read access to only the spaces or pages Claude should see. For Google Drive, share just the relevant folders with the dedicated Google account you created for Claude. For project or ticket trackers, add the service account only to the projects it needs. All of this is done with each tool's own permissions, because the connector in Claude Tag has no control for choosing pages, folders, or projects.